**Q: Porting our EFS bucket registration from Java to PHP. Are the parameter names identical?**

One matches and one differs in capitalization. In the external storage create call (`POST /v1/organizations/external_storage`) for Enterprise Frontier Safeguards (EFS) on Claude Platform, `provider_config` is `providerConfig` in both Java and PHP. The `user_profile_id` parameter, which ties the bucket to a customer, is `userProfileId` in Java but `userProfileID` in PHP, with a capital D. C# and Go share their own forms: `UserProfileID` and `ProviderConfig`. Make sure the user profile survives the port, since it can't be added after the bucket is connected and, without it, other customers' data can end up in the bucket.